**Why `stdout` can be missing from a code execution result**

If Python code that Claude runs with the code execution tool calls the web search tool, the beta Claude Messages API does not return the usual `code_execution_result`. The substitute has no `stdout` field; standard output appears encrypted, under `encrypted_stdout`. The rest matches the ordinary block: `stderr`, `return_code`, and a `content` array whose `code_execution_output` entries each have a `file_id`. A parser can spot this case by its type, `encrypted_code_execution_result`.